**Q: Checking my understanding of the datapack-builder skill: in a hospitality workbook, RevPAR and ADR get dollar signs, but the room count doesn't. Correct?**

Yes. For real estate and hospitality data packs, the datapack-builder skill in Anthropic's investment-banking plugin (financial-services repository on GitHub) puts ADR (Average Daily Rate), RevPAR (Revenue per Available Room) and NOI (Net Operating Income) in currency format. Rooms and square footage are plain numbers with no $ sign. Occupancy and cap rates are shown as percentages.

This matches the skill's general formatting rules, under which data that measures money gets a $ sign, data that counts things does not, and percentages display as 15.0% rather than 0.15.